**Q: Which fields record human sign-off on a supplier-caused flag in the claude-for-manufacturing plugin?**

Three fields do. The supplier-caused flag is the payload that `root-cause-capa` emits and `supplier-quote-request` consumes, and its approval fields implement rule 8 of the rules governing the plugin's contracts. `approved_by` is a string or null naming the human owner who confirmed the determination. `approved_at` is a timestamp with zone, or null. Both are required to act. `approval_state` is a required enum whose values are `draft`, `approved` and `rejected`. The contract's worked example of an approved flag fills them in like this:

```yaml
approved_by: "Priya Raman, Quality Manager"
approved_at: 2026-09-08T11:40:00-04:00
approval_state: approved
```